# Will It Fit? Sizing a Translation Job for Claude Sonnet 5

A publisher wants Claude Sonnet 5, a legacy Sonnet model, to work with a 600,000-word archive and to produce one translated volume estimated at 200K tokens. Two limits need checking.

**Input side.** The context window of Claude Sonnet 5 holds 1M tokens. An engineer recalls that a million tokens covers about 750k words and concludes that the archive fits. That figure applies only to models that predate the current tokenizer, which arrived with Claude Opus 4.7. On the current tokenizer, 1M tokens is roughly 555k words, or about 2.5M Unicode characters. At 600,000 words the archive is over that estimate, so the team must split or trim it. Scanned illustrations can be included, since Claude Sonnet 5 takes text and images as input, although it returns text only.

**Output side.** The synchronous Messages API caps Claude Sonnet 5 at 128K output tokens, which is too small for a 200K-token volume in one response. The Message Batches API raises the ceiling to 300k output tokens when the request carries the `output-300k-2026-03-24` beta header. This is a beta capability of batches, and the synchronous limit stays at 128K. The header also works with Claude Opus 5.5, Claude Opus 5, Claude Sonnet 5.5, Claude Haiku 5.5, Claude Opus 4.8, Claude Opus 4.7, Claude Opus 4.6 and Claude Sonnet 4.6.

**Outcome.** The team divides the archive and submits the translation as a batch with the beta header. For future jobs, its planning script will ask the Models API, which reports a model's limits and capabilities programmatically, so that it does not depend on an engineer's memory.